**Annotated timeline: a video-rendering assistant built on async tools (Claude Messages API)**

The assistant has a custom `render_video` tool that takes minutes. With async tools, the application answers the call right away with `status: "running"` and supplies the outcome later as a late `tool_result`. The `wait` tool is declared, so Claude could call it, but in this conversation it doesn't.

**10:00.** Claude, on `claude-opus-5-6`, calls `render_video`. The application returns a running result for job 7.

**10:00.** Claude says the render has started. The response has `stop_reason: "end_turn"` and no tool call. A loop that quit here would strand the render's result, so the application keeps going while job 7 runs. No `wait` call is pending. The application does the waiting itself and plans to send a `user` message with the late result.

**10:02.** The user asks which format the file will have. No result is ready, so the question goes out as an ordinary message. The call remains running, and Claude answers and ends its turn.

**10:06.** The render has just finished when the user writes again. Both items go in one message, with the result first:

```json
{
  "role": "user",
  "content": [
    {"type": "tool_result", "tool_use_id": "toolu_01", "content": "Job 7: render finished, intro.mp4"},
    {"type": "text", "text": "Can we add captions next?"}
  ]
}
```

**The same moment on Claude Haiku 5.5.** The 10:06 step becomes two requests. The first carries only the `tool_result`. The question about captions follows once Claude has responded. Claude Haiku 5.5 disregards a late result more often when user text shares the message with it.